**The option I was hoping for isn't in the features table on the Rust SDK docs page. Can I conclude that the crate doesn't have it?**

Not from that table alone, because it is only a partial list. For the Anthropic Rust SDK (in beta), the table shows `admin`, `schemars`, `opentelemetry-0_33`, `test-util`, `native-tls` and the cloud platform features `bedrock`, `aws`, `vertex`, `google-cloud` and `foundry`. The `anthropic` crate has other Cargo features, and its docs.rs reference at https://docs.rs/anthropic lists them. Look there before you decide that an option is missing. If you find the feature, turn it on with `cargo add anthropic --features <feature>`, using the name from the reference.